Colorblind users of Claude Code can switch the interface to colors designed for them. Two colorblind-friendly options are named `light-daltonized` and `dark-daltonized`. The `/theme` command is one way to choose a color scheme. The other is the `theme` setting, which governs the interface colors:

```json
{
  "theme": "light-daltonized"
}
```